The Blockworks plugin is an entry in the Claude plugin marketplace that supplies crypto research and market data from Blockworks. Its listing names four things a user can do with it. The first is searching research, news and governance documents. The second is querying datasets on assets, protocols and markets. The third is reading the monitoring coverage that Blockworks produces on industry developments, and the fourth is reading the user's own watchlists.